**How freely can a client order its answers?**

Almost completely. With async tools on in Claude Managed Agents (beta), a client doesn't need an idle session to reply to tool calls: answers are accepted during `running`, and the last call to arrive can be the first one answered. A single case is strict. If a custom tool call requires the client's approval, reporting the tool's output before the decision is rejected with a 400 error. For such a call, send `user.tool_confirmation` and only then `user.custom_tool_result`.